From a terminal, adding a User to an RBAC Group in a Claude Enterprise organization takes one command with three headers and a one-field JSON body:

```bash
curl https://api.anthropic.com/v1/organizations/rbac_groups/$RBAC_GROUP_ID/members -H 'Content-Type: application/json' -H 'anthropic-version: 2026-10-21' -H "Authorization: Bearer $ANTHROPIC_API_KEY" -d '{"user_id": "user_01WxYzAbCdEfGhJkMnPqRsTu"}'
```

The headers set the content type, the optional `anthropic-version` value and the bearer credential. The target group must not have source type `"scim"`, because identity-provider-provisioned membership is closed to API changes. The command calls the Claude API's beta Add RBAC Group Member endpoint.